# Reading a List Connector Request Blocks response

`GET /v1/organizations/connector_request_blocks` returns the Connector Request Blocks of a Claude Enterprise organization, with the most recently set block at the top. A block stops members from asking for one directory connector in claude.ai. The endpoint belongs to the Claude API's beta Connectors API, which only Claude Enterprise organizations can use.

```bash
curl https://api.anthropic.com/v1/organizations/connector_request_blocks \
    -H 'anthropic-version: 2026-10-21' \
    -H 'anthropic-beta: ce-connectors-2026-09-16' \
    -H "Authorization: Bearer $ANTHROPIC_API_KEY"
```

A 200 response has this shape, shown with placeholder values:

```json
{
  "data": [
    {
      "created_at": "2019-12-27T18:11:19.117Z",
      "directory_connector": {
        "id": "id",
        "description": "description",
        "directory_url": "directory_url",
        "name": "name",
        "type": "directory_connector",
        "url": "url"
      },
      "type": "connector_request_block"
    }
  ],
  "next_page": "next_page"
}
```

**What sits at the top level?** Two fields do: `data`, which is an array of `BetaConnectorRequestBlock` objects, and `next_page`.

**What is in each block?** It has a `type` that is always `connector_request_block`, a `created_at` datetime, and the blocked `directory_connector`.

**Why does one connector show nothing but an ID?** The `directory_connector` object has a `type` that is always `directory_connector`, plus `id`, `name`, `description`, `directory_url` and `url`. When the connector directory does not show the listing to the organization, only `id` is set.

**Is `url` the server's full address?** No. It is the origin alone, scheme://host[:port], and the path and query never appear.

**When is `url` null?** It is null if the listing has no fixed URL, meaning it has none or the URL is chosen at enable time. It also becomes null once the connector is delisted.